Before any code is written, an engineering lead at a tutoring company wants to settle how the new Zoom feature will log in, because he suspects that decision will affect the rest of the design. This is one of the two cases the `/setup-zoom-oauth` skill is meant for. The skill belongs to the partner-built Zoom plugin for Claude in Anthropic's knowledge-work-plugins repository, and it says to use it "when auth is the blocker or when auth choices will shape the entire integration."

Its scope has five parts:

- App type selection
- OAuth grant selection
- Scope planning
- Token exchange and refresh
- Auth debugging and environment assumptions

The first four match the lead's planning questions. The fifth covers the other case, in which a team is already building and authentication is what blocks it.